**Q: A colleague says SharedArrayBuffer is no longer strictly required for the Zoom Video SDK for Web. True? If so, do the cross-origin headers still have a purpose?**

Your colleague is right. The Zoom plugin's video-sdk/web skill, in Anthropic's knowledge-work-plugins repository, notes that as of v1.11.2 SharedArrayBuffer is elective, meaning not strictly required. The headers still have a purpose, though. Under its guidance on SharedArrayBuffer for HD video, the skill says to configure two headers on your server for optimal performance and HD video:

```
Cross-Origin-Opener-Policy: same-origin
Cross-Origin-Embedder-Policy: require-corp
```